A job that you would normally do yourself, or pass along to a teammate, is the right kind of job to give Claude in a channel. Raise it in the place where you would have asked a person, let Claude take it through to the finish, and offer corrections along the way. Treating Claude like a colleague in this manner is one of three recommended habits for using Claude Tag.